**Can I send a label or the marketplace name as an extra form field along with the zip I'm validating?**

No. `validate_archive` in the Claude Enterprise Plugins API accepts `multipart/form-data` with exactly one part, named `archive`, sent as a file part with a file name. No other form field is accepted, so keep labels on your side.

The file is a `.zip` of the marketplace directory, no larger than 32 MB, using only DEFLATE or STORE compression. Its contents may sit at the root or inside one wrapping folder, the layout a Git host's download produces. With the Python SDK, open the file in binary mode:

```python
client = anthropic.Anthropic()

with open("marketplace.zip", "rb") as archive:
    report = client.organization.plugin_marketplaces.validate_archive(archive=archive)
```